**Q: My batch jobs on Claude Haiku 4.5 need much longer outputs. Is there a header for that, and which models take it?**

There is a beta header, `output-300k-2026-03-24`, that allows up to 300k output tokens on the Message Batches API, but Claude Haiku 4.5 is not among the models listed as supporting it. The supported models are Claude Opus 5.5, Claude Opus 5, Claude Sonnet 5.5, Claude Sonnet 5, Claude Haiku 5.5, Claude Opus 4.8, Claude Opus 4.7, Claude Opus 4.6 and Claude Sonnet 4.6. To stay in the Haiku family, move the job to Claude Haiku 5.5. The 300k figure is for batch requests that carry the beta header; the synchronous Messages API limit for Claude Haiku 5.5 is 128K tokens.